An IT support analyst, Hana, is helping a colleague whose terminal assistant can't reach Chrome. The colleague belongs to a department organization and a company-wide one on claude.ai and can't remember which he chose when he signed in to Claude Code.

Claude Code can show this directly. At the Claude Code prompt, he runs:

```text
/status
```

The `Organization` row names the claude.ai organization that Claude Code is signed in to.

Hana needs this value because Claude Code's Chrome integration requires the Claude in Chrome browser extension to be signed in to that same organization when a user belongs to several. A mismatch makes Claude's browser tools return "Browser extension is not connected", even with one claude.ai account on both sides. The name in the `Organization` row is the one the extension should use.